**Q: I assumed the Zoom Cobrowse SDK has a built-in setting to show agents just the last four digits of an account number. Which option turns it on?**

According to the Form Completion Assistant use case in the partner-built Zoom plugin (Anthropic's knowledge-work-plugins repository), no such option exists. It says partial masking, such as showing only the last 4 digits, is not natively supported and requires a custom implementation. Its example is a small helper:

```javascript
function partialMask(value) {
  return '*'.repeat(value.length - 4) + value.slice(-4);
}
```

The function replaces every character except the final four with an asterisk. The use case suggests partial masking for account numbers and for phone numbers, where it proposes showing the area code.